**Questions and answers: what the compliance activity feed keeps and what it leaves out**

These answers concern `GET /v1/compliance/activities` in the Claude Compliance API.

*Will I see every time an OAuth app loses its connection to my organization?*
No. An OAuth connection is the consent given to an OAuth app, created when a member approves the app's request (`platform_oauth_connection_granted`). `platform_oauth_connection_revoked` reports that the consent ended and that the app gets no new tokens through it, but some revocations go unrecorded. A revocation by the app, or by the organization that registered it, can show up only in the registering organization, if it shows up anywhere.

*Does a telemetry destination update show before and after values for every setting?*
It does not. `platform_telemetry_destination_updated` includes configuration, state and workspace-scope changes, yet previous and current values are kept only for the endpoint URL, the traces URL, the content mode and the workspaces type.

*How do I learn which workspaces an update moved?*
When an update changes the list through `workspace_ids`, the workspaces put on or taken off it are also recorded as `platform_telemetry_destination_workspace_added` and `platform_telemetry_destination_workspace_removed` activities.

*After an agent memory version is redacted, does it vanish from the document's history?*
The version stays in the history. Redaction scrubs the stored content of that one historical version of the agent memory document, and the feed records the action as `platform_memory_version_redacted`.